A retail company's systems administrator has a rollout checklist for its Claude Enterprise plan: turn on the new features Monday, move staff to team-specific access Tuesday, and define who gets what on Wednesday. She wonders whether the order matters.

It does. When setting up role-based permissions on an Enterprise plan, create the custom roles before enabling any features and before migrating any members. A custom role is a named set of capabilities and permissions that reaches members through their groups. Building the roles first means they are ready to enforce access the moment the features turn on.

Wednesday's task therefore moves to the top of her list. She goes to Organization settings > Roles, clicks "Add role," configures and saves each role in her plan, and only afterward enables features at the organization level and moves members to "Custom."